**Console output of Claude spans in a Go service**

For spans of Claude requests to be printed by a Go service without any OpenTelemetry SDK so far, two OpenTelemetry paths are fetched together: `go.opentelemetry.io/otel/sdk` and the console exporter `go.opentelemetry.io/otel/exporters/stdout/stdouttrace`. Services already using the OpenTelemetry SDK don't need that command. The spans themselves come from the Anthropic Go SDK, installed or upgraded at the path ending in `/v2@latest`.

```bash
go get github.com/anthropics/anthropic-sdk-go/v2@latest
go get go.opentelemetry.io/otel/sdk go.opentelemetry.io/otel/exporters/stdout/stdouttrace
```